Does an MCP tunnel's entry vanish from the Claude Console once someone archives it? It doesn't. The tunnel, which used to carry traffic to MCP servers inside a private network, no longer accepts connections and never will again, but you can still see it. Visit `platform.claude.com/workspaces/default/resources/mcp-tunnels`, the page for this Claude Platform research preview feature, choose the tunnel's workspace in the sidebar, and set the list filter to **All** or **Archived**.